**Logs that alternate between 401 and 403**

Requests for a single customer may show a 403, then a 401, then a 403 again, all with the same access token. In the Claude API's linked billing beta, that mix is possible after the link between the customer's Claude organization and your user profile has ended, so neither status can be expected to come first or to persist. Handle both errors on this path: 401 `authentication_error` and 403 `user_profile_billing_not_authorized`.